**Steps for swapping out a leaked connect token on Helm?** *Claude Enterprise MCP tunnel. We keep the token in a Kubernetes Secret that we created by hand, with no secrets tool involved.*

When you store the token yourself, the fix is to move to a new Secret:

1. Note the old Secret's name from `tunnel.connectTokenSecret` in `values.yaml`.
2. Create a new Secret that holds the connect token your Owner issued.
3. Set `tunnel.connectTokenSecret` to the new name.
4. Apply the change, then wait until no old pod remains and every new pod is Ready.

From then on, never set the old name again, and never roll back to a revision that names it. That Secret contains the leaked token. You recorded its name so that you can delete it once the pods read only the new Secret.